The `fallbacks` parameter is the Claude API's mechanism for server-side fallback, and Claude Models on Google Cloud (Google managed) does not support it. On this offering, which Google operates within Google Cloud's Agent Platform, the replacement is the client-side fallback pattern. Code that sets `fallbacks` elsewhere therefore needs its fallback handling moved to the client before it runs against the Google-managed service.